A data steward inherits hundreds of tables with barely any notes, and colleagues keep asking her what the columns mean. Cox Automotive applies Claude to this problem as part of its internal data governance. According to Anthropic's case study, its system starts from sparse metadata, the limited descriptive information already attached to the data, and generates comprehensive descriptions of datasets within the company's enterprise data platform. The case study cites analyzing the internal data catalog and generating detailed dataset table and column descriptions as complex tasks for which Cox Automotive could select Claude 3.5 Sonnet. The descriptions help teams better understand and use data assets, which the case study says reduces friction and creates a flywheel effect for further AI applications. Users validate and accept the generated content.